Drivers using an auto body shop's Claude-powered estimator type a sentence and upload photos of the dent. The developer exported only the sentences as test cases, and in testing the estimator keeps asking for pictures.

The cases are incomplete. To define an eval "input" for a Claude flow, ask what one request carries besides the user's text. There are four things to check:

- attached files or images
- user metadata or a profile
- summarized memory of prior conversations
- a container image or workspace for an agent to run in

For the estimator, the photos clearly belong in each case. If the app also sends a customer profile or a summary of earlier chats, those belong too. The aim is for every case to carry all that the entry point, the code that receives the request, needs.